A ceramics maker in Portugal plans to start selling to buyers in Germany. She wants to know what people there search for, which phrases belong together, and whether those searchers mean to buy or are just curious.

The Ahrefs Skills - Automations.app plugin, listed in the Claude marketplace on claude.com, has a skill for this called `ahrefs-keyword-research`. It finds Ahrefs keyword clusters, which are groups of related search terms, by five factors: intent, country, volume, Traffic Potential, and SERP fit. SERP is short for search engine results page.

Two of the five map directly onto her situation. Country matters because her target is Germany, and intent matters because she wants to separate buyers from browsers. Volume, Traffic Potential and SERP fit complete the set. The skill is one of twelve read-only Agent Skills in the plugin, which she installs by choosing "Add to Claude" on its marketplace page.